**We run a horizontally scaled MCP server. Surely asking the user several questions during one tool call means a shared session store or sticky routing?**

For ephemeral tools, which accumulate no state on the server side, MCP SEP-2322 (Multi Round-Trip Requests, created 2026-02-03) removes that need. Its multi-round Azure DevOps example has an `update_work_item` tool ask the user two questions in turn, first the resolution and then the original work item ID. Across both elicitation rounds, the server holds no in-memory or persisted state. The accumulated context travels through the client in `requestState`, which the server issues and the client returns as an opaque value. Any server instance can therefore handle any individual round. SEP-2322 is a breaking change to server-initiated requests, and the current MCP specification holds the authoritative requirements.